**Q: I've held off on skill scanning in Claude Desktop because it's a beta. Is that still so? And if it went GA, is it already running for us?**

It has left beta, but it didn't switch itself on. Claude Desktop v18.19841.1 (2026-12-01) removed the Beta label from `skillScanningEnabled`, the setting for skill scanning in third-party (3P) deployments, and skill scanning became generally available.

The feature stays off until an administrator turns it on. If nobody in your organization has enabled `skillScanningEnabled`, updating to that release didn't start skill scanning.